# Version questions about the Claude Code self-hosted runner

The runner executes Claude Code cloud sessions on your Linux or macOS hosts. Self-hosted environments are in public beta on Team and Enterprise plans, and several runner behaviors depend on the installed Claude Code version.

**Which version can produce a proxy credential per connection?** v2.1.238 or later. `--proxy-authorization-command` runs your shell command each time the runner connects to the egress proxy and uses the trimmed stdout as the `Proxy-Authorization` value. Set `HTTPS_PROXY` or `HTTP_PROXY`, and don't combine it with `--proxy-authorization-file`.

**Why do a repository's hooks still apply with `--trust-workspace false`?** Ignoring hooks takes v2.1.319 or later. Ignoring `model` and access-granting `sandbox.*` keys such as `sandbox.network.allowedDomains` takes v2.1.339 or later. The flag is on by default, honoring the repository's `permissions.allow` and `additionalDirectories`, and `false` drops both. Also check any wrapper script or runner `command` hook: unless it passes on `CLAUDE_CODE_IGNORE_PERSISTED_TRUST`, it can undo `false`.

**Where do needed settings go once trust is off?** Into the `settings.json` of the host config directory, which the runner seeds each session from. Write `additionalDirectories` entries as absolute paths.

**When can an existing folder serve as the clone?** From v2.1.328, with `--repository-folder <owner>/<repo>=<folder>`. It applies at `--capacity 1` to a repository that no `checkout` hook prepares. The flag is unset by default and repeatable, and `SELF_HOSTED_RUNNER_REPOSITORY_FOLDER` accepts comma-separated entries.

**Can a resumed session lose its slot before the startup timeout?** On v2.1.337 or later, yes. `--startup-timeout-min` (`SELF_HOSTED_RUNNER_STARTUP_TIMEOUT_MS`) waits 15 minutes by default for an uninitialized child process before releasing the slot, and `0` disables it. If the `--release-idle-session-min` limit arrives first, the runner can apply it to a resumed session that loads with nothing to run.